**Q: ip-legal setup printed ✓, ⚪ and ✗ next to my integrations. Meaning?**

Those are the three status marks that the cold-start-interview skill of the ip-legal plugin (Anthropic's claude-for-legal repository) has Claude use for each integration.

- ✓ means connected (tested). Claude is told to report it only after a successful response to a test, such as a simple MCP list or search call, and never on configuration alone.
- ⚪ means configured but not verified. It is used when there is no way to probe the connector, and it prompts you to open your MCP settings to confirm.
- ✗ means not found. That line states which feature falls back to which manual alternative, and how to connect.